**My agent shouldn't have bash, but I still want the rest of the built-in tools. Do I have to drop the whole toolset?**

No, you can disable just that tool. In Claude Managed Agents (beta `managed-agents-2026-04-01`), the built-in tools arrive through the `agent_toolset_20260401` entry in the agent's `tools` array. That entry has a `configs` array for per-tool settings. Add an object there with the tool's `name` and `"enabled": false`:

```json
{
  "type": "agent_toolset_20260401",
  "default_config": { "enabled": true },
  "configs": [
    { "name": "bash", "enabled": false }
  ]
}
```

Send it in the body of your cURL call to `POST https://api.anthropic.com/v1/agents`. The same object shape works for other tools in the toolset, such as `web_fetch` or `web_search`: change the `name` value.